**Questions and answers on the Claude Code Security Reviewer**

The Claude Code Security Reviewer (anthropics/claude-code-security-review) is a GitHub Action that uses Claude Code to analyze pull requests (PRs) for vulnerabilities.

**Which input must be provided?**
Only `claude-api-key` is required. It holds an Anthropic Claude API key, has no default value, and needs a key enabled both for the Claude API and for Claude Code usage.

**Can the analysis run on every commit?**
Yes, through `run-every-commit`, which also skips the cache check. It is `false` by default. On PRs with many commits it may increase false positives, according to a warning in the README.

**Does it claim to find logic, configuration or dependency problems?**
The README says it does. Business logic flaws include race conditions and time-of-check-time-of-use (TOCTOU) issues. Configuration security covers insecure defaults, missing security headers and permissive CORS. Supply chain risks are vulnerable dependencies and typosquatting.

**What about code execution and cross-site scripting (XSS)?**
Both are listed. Code execution comprises RCE (remote code execution) via deserialization, pickle injection and eval injection. For XSS, the README names the reflected, stored and DOM-based kinds.

**Where is the implementation?**
It sits in the `claudecode/` directory. The main audit script for GitHub Actions is `github_action_audit.py`, and `prompts.py` has the security audit prompt templates. False positive filtering is handled by the logic in `findings_filter.py` and the Claude API client in `claude_api_client.py`. JSON parsing utilities are in `json_parser.py`, and Python dependencies are in `requirements.txt`.

**How is it tested?**
The `test_*.py` files are its test suites, and `evals/` contains eval tooling for testing Claude Code on arbitrary PRs.